Hana looks after build servers at a publishing house. She tested her runner VM's outbound restrictions as root, and outside hosts answered. Root passes through the rule, so that run says nothing about what a runner can reach.

For Claude Code's self-hosted Agent Proxy (public beta), the real test of the runner egress rule runs the egress check script, `egress-check.sh`, on a throwaway Linux VM with the same settings as the runner unit:

```bash
sudo systemd-run --quiet --pipe --wait -p User=claude -p NoNewPrivileges=yes -p CapabilityBoundingSet= -p 'RestrictAddressFamilies=AF_UNIX AF_INET AF_INET6 AF_NETLINK' -p 'SystemCallFilter=~@keyring io_uring_setup io_uring_enter io_uring_register' -p SystemCallErrorNumber=EPERM -p SystemCallArchitectures=native -p TemporaryFileSystem=/run:ro -p PrivateTmp=yes bash -s < egress-check.sh
```

The script checks that the proxy answers and that other paths are blocked. Her root run counts as the control run that comes first. The rule passes when each line starts with `PASS` and the script exits 0.